**Storage bucket fix is deployed. Poll the Claude Admin API every five minutes until it turns green?**

Frequent polling won't help, because `status.healthy` usually stays `false` until Anthropic's next daily check passes. Read `status.last_checked_at` on the customer-owned storage bucket and schedule one more request about a day after that time:

```http
GET /v1/organizations/external_storage/{external_storage_id}
anthropic-beta: efs-2026-10-01
```

If the last check ran Monday morning, ask again around Tuesday morning. Should `status.healthy` still be `false`, go through the repair steps again and recheck a day after the new check time.

Run this on your own timer. The `external_storage.recovered` organization webhook event (beta, Claude API) might never arrive, so don't make it the trigger. Once the flag reads `true`, tell your Anthropic account team the bucket works again.